Once a band's venue is confirmed, a concert-tour logistics agent on Claude Opus 5.5 deletes its venue-search tool from the next request to keep things tidy. That request comes back as a 400 error, although no message was touched.

The `tools` list is part of what Claude's earlier reasoning is tied to. On models with preserved thinking, such as Claude Opus 5.5, each thinking block that you send back goes through a prefix check covering everything ahead of it in the request: the `system` prompt, the `tools` and every earlier message. If any one of the three has changed, the block fails the check and the request can get a 400 error.

The fix is to treat the conversation as something to add to. The agent keeps `system` and `tools` as they were, venue search included, leaves past messages alone, and puts new messages at the end.